`ClaudeModel(id:capabilities:)` covers model IDs that Claude for Foundation Models, the beta Swift package, has no constant for. You state what the model accepts and pass the value as `name:` to `ClaudeLanguageModel`. The package offers no shorthand that guesses, on purpose: it selects request fields from the declared capabilities, and a field that the model rejects is a hard error.

```swift
let model = ClaudeModel(
  id: "claude-experimental-x",
  capabilities: .init(samplingParams: false, effortLevels: [.low, .high])
)
ClaudeLanguageModel(name: model, auth: auth)
```